A project coordinator at an engineering company thinks of iManage in terms of workspaces more than single files. He is preparing a short briefing for colleagues and needs to say which of Claude's actions would apply at that level if the company connects the two systems.

The answer is in the tool list of the iManage Work Connector for MCP, which the Claude marketplace lists under the name iManage Work. Four of its 14 tools are workspace-related:

```
get_recent_workspaces
get_workspace_profile
get_workspace_templates
search_workspaces
```

Three of them are `get_` tools, named for recent workspaces, a workspace's profile and workspace templates. The fourth, `search_workspaces`, is listed separately from the connector's `search` tool, so the coordinator's briefing should name the two as distinct tools.